**Decision guide: which deletion guidance applies to your use of Claude?**

Anthropic's Privacy Center answers data deletion questions separately for commercial and consumer products. Work through these questions to find the guidance that fits your case.

**1. Do you use Claude on the Free, Pro or Max plan?**
These three plans are Anthropic's consumer products. The Privacy Center article about deleting data sent via API was not written for them, so go to the separate consumer guidance.

**2. Do you use Claude Code from an account on Free, Pro or Max?**
Your usage is treated under the consumer guidance too. Because the account is on a consumer plan, the API deletion article is not the one to read.

**3. Do you use a commercial product such as Claude for Work or the Anthropic API?**
The article "Can you delete data that I sent via API?" is scoped to these products, so you are in the right place.

**4. Are you a paid API customer hoping to have specific data removed on request?**
That kind of one-off removal is known as ad hoc deletion, and Anthropic does not support it for paid customers of the Anthropic API.

A common mistake to avoid is carrying an answer across the line. The statement about ad hoc deletion concerns paid API customers, so a Claude Max subscriber should not assume it describes their account and should consult the consumer guidance.